**Testing mail reachability from the right machine in self-hosted Managed Agents**

Reaching the mail server from a laptop proves little, because the requirement on a self-hosted Claude Managed Agents deployment is that the server itself can reach the mail host and port directly. Confirm that, and recheck what `mail.host` and `mail.port` contain, then restart the server if anything was changed. These are the steps to take whenever the server log or the `check-mail` command shows a message containing `i/o timeout`, `connection refused`, or `lookup`.